To label Claude's reasoning separately from its reply in a Java log, handle the two kinds of block apart. The Claude API delivers them as distinct entries in the response content, and the Java SDK types each entry as `ContentBlock`, with `thinking()` and `text()` accessors. A model such as Claude Opus 5.6 returns empty thinking text by default, so request `ThinkingConfigAdaptive.Display.SUMMARIZED` first.

```java
Message response = client.messages().create(params);
for (ContentBlock block : response.content()) {
    block.thinking().ifPresent(t -> System.out.println("[thinking] " + t.thinking()));
    block.text().ifPresent(t -> System.out.println("[answer] " + t.text()));
}
```